**Getting US-only inference on Claude Models on Google Cloud (Anthropic managed)**

Keeping inference in the US is a per-request choice on Claude Models on Google Cloud (Anthropic managed): every request that should run there includes `inference_geo: "us"`. The `locations/global` segment of the base URL doesn't conflict with this, because the location and the place where inference runs are separate things. Leave the location at its default of `global` and don't change it to pursue US processing. The environment variable behind that location value is `ANTHROPIC_GOOGLE_CLOUD_LOCATION`.